**Explaining a broken session instead of staying silent**

Because the application, not Claude, runs commands for the Claude API bash tool (`bash_20250124`), Claude learns about a failed command or a broken session only from what the application sends back. The report has two parts. The error text goes into the `content` of a `tool_result` block, and a flag on the same block labels the call as a failure. That flag is `is_error`, with the value `true`:

```json
{
  "type": "tool_result",
  "tool_use_id": "toolu_01A09q90qw90lq917835lq9",
  "content": "Error: command did not finish within 30 seconds",
  "is_error": true
}
```